**The budget ceiling in eval hill-climbing**

The budget ceiling is the spending limit agreed for hill-climbing a Claude-powered app when cost is a guardrail. Every round, cumulative spend is recomputed from the `results.jsonl` files plus the billed usage on any failed attempts in `errors.jsonl`, then checked against the ceiling. Going over requires asking the user first. The ceiling is also no hard wall: if the test score is clearly still climbing at the limit, the loop offers to continue.